**Check Claude's last response before sending delayed output**

Two common situations arise when a slow custom tool finishes. Claude may have just called other tools, in which case their answers and the finished output share one `user` message. Or Claude may have ended its turn, and then the output can be sent alone, with nothing else in the message, provided the turn-ending response had content. This is how the Claude API's async tools position a late result, the `tool_result` block that follows an earlier running result.